While a lab-scheduling assistant was paused on a slow instrument booking, the user typed a new question. The developer's code sent that question along immediately. It had answered the booking call earlier but ignored Claude's most recent call, which was simply a request to pause, because it matched none of the app's own functions.

That request was a call to the wait tool (always named `wait`), which belongs to async tools in the Claude Messages API, and it needs an answer like any other call. Each call in one of Claude's responses must get its `tool_result` in the very next message, placed ahead of any other content. Otherwise the API returns the 400 error `` `tool_use` ids were found without `tool_result` blocks immediately after ``.

Check the last response for a wait call, answer it and every other call first, and put the user's question after those results.